TinyFish, a Claude marketplace plugin that can watch websites for changes, lists eight monitoring tools: `create_monitor`, `get_monitor`, `list_monitors`, `update_monitor`, `run_monitor`, `pause_monitor`, `resume_monitor` and `cancel_monitor`. A monitor in TinyFish is a recurring check set up on a web page or a search topic, used for things such as price tracking and change detection.